A graduate student proofreading his thesis defense deck taps the Right arrow to see the next slide, and a rectangle on the current slide scoots sideways. He made the deck with Claude Slides, the presentation template for Claude artifacts, which is available on all plans.

The cause is the selection. When an object is selected in the Claude Slides editor, the arrow keys move that object, so he needs to press Escape first. With nothing selected, the Left arrow or Page Up goes to the previous slide, and the Right arrow or Page Down goes to the next one, on both Mac and Windows. Cmd+Z (Ctrl+Z on Windows) is the undo shortcut for the accidental nudge. If he uses a screen reader, he hears the new slide's number and title each time the slide changes.